A product manager reading a specification wonders whether the finished app will ping his phone when something changes, and whether a slip of the mouse can be taken back. The document is the Canopy build plan, which describes a JIRA-like app in Anthropic's archived riv2025-long-horizon-coding-agent-demo repository. On the first question the answer is no: the plan states "No external push notifications (local only)". Canopy's notifications are toasts, short messages shown inside the app, which confirm actions such as an issue being created or saved. Failures produce error toasts. On the second question, the plan specifies undo action toasts with a 5-second window, so an action offered for undo has to be reversed within those five seconds.